To inspect HTTP headers on Claude's replies, the developer of a delivery-dispatch system wrote a second code path that skips the client library and calls `fetch()` by hand. Now two implementations have to be maintained.

The second path can go. Most methods in the Anthropic TypeScript SDK return an `APIPromise`, a promise with two methods that expose the raw `Response` from `fetch()`. `.asResponse()` gives the `Response` without reading the body, and `.withResponse()` gives it together with the parsed data.

```typescript
const { data, response } = await client.messages
  .create({
    max_tokens: 1024,
    messages: [{ role: "user", content: "Draft a route note." }],
    model: "claude-opus-5-6"
  })
  .withResponse();
console.log(response.headers.get("X-My-Header"));
```

For an error status, both methods throw an `APIError` instead of returning the response, so the code still needs error handling. Helpers such as `client.messages.stream()` and `client.beta.messages.toolRunner()` don't return an `APIPromise`.